**Q: I open my app inside Zoom and get an empty panel. No error, nothing. What should I check?**

Check the domain allowlist first. The zoom-apps-sdk skill in the partner-built Zoom plugin (anthropics/knowledge-work-plugins) warns that a Zoom App's URL must be in the Zoom Marketplace domain allowlist, and that without it Zoom shows a blank panel with no error. To add it, open your app in Zoom Marketplace, go to the **Feature** tab, find **Add Allow List** under **Zoom App**, and enter your domain, such as `yourdomain.com` for production or `xxxxx.ngrok.io` for development. Your own domain isn't the only entry: the skill says to also add `appssdk.zoom.us` and any CDN domains that the app uses.